`client.beta.organization.external_storage.retrieve` in the Anthropic Python SDK fetches one Amazon S3 customer-owned storage bucket through the Admin API. Customer-owned storage is your own bucket used with Enterprise Frontier Safeguards, which is in beta. Pass the storage ID as the argument, then read `status.type` on the returned object to see where the bucket is in its lifecycle.

```python
client = anthropic.Anthropic()

storage = client.beta.organization.external_storage.retrieve(
    "estrg_01SDCCSbTxrXDpWc1phhtcfK"
)

print(f"status: {storage.status.type}")
```